`$client->beta->sessions` is the beta sessions interface of the Anthropic PHP SDK, and its calls can be wrapped in an application's OpenTelemetry span. Below, a span named `summarize_issues` is active while `events->send()` delivers a `user.message` event holding one `text` content block to the session identified by `$session->id`.

```php
use OpenTelemetry\API\Globals;

$tracer = Globals::tracerProvider()->getTracer('my-service');
$span = $tracer->spanBuilder('summarize_issues')->startSpan();
$scope = $span->activate();

try {
    $client->beta->sessions->events->send(
        $session->id,
        events: [
            [
                'type' => 'user.message',
                'content' => [['type' => 'text', 'text' => 'Summarize the open issues']],
            ],
        ],
    );
} finally {
    $scope->detach();
    $span->end();
}
```